**Keeping your place in a Claude Code conversation in VS Code**

Sending a message in the Claude Code chat panel normally jumps the view to the end of the conversation. To hold your scroll position instead, turn off `claudeCode.scrollToBottomOnSend`, which needs v2.1.275 or later of the VS Code extension. You may also notice your own message staying fixed at the top as you read down Claude's answer. That behavior is on by default in v2.1.330 and later, and it is controlled by `claudeCode.pinPrompt`.